The customize skill of Anthropic's legal-clinic plugin (repository anthropics/claude-for-legal) declares which requests it serves in its frontmatter description: "change my [thing]", "new semester", "add a practice area", "update my config" or "customize". Its argument is either the name of a section of the clinic profile, which is the clinic's saved configuration, or a description of the change wanted. The frontmatter states this as follows:

```yaml
name: customize
argument-hint: "[section name, or describe what you want to change]"
```